**Q: Claude chained two risky commands on one line and Blast Radius showed me a report. That report covers everything on the line, right? And Proceed only runs what it measured?**

Neither belief is correct. Blast Radius, the Claude Code mod that holds risky shell commands and reports what they would change, measures only the first risky part of a command line. A second risky part later on the line isn't in the report.

Pressing Proceed, however, runs the whole line as written, including parts that were never measured. The pane also shows the command on one line and cuts it off if it's long, so the later parts of a long command line may not be visible when you decide.